**Q: I manage a small public-sector team and we're always stretched thin. What kinds of work does Anthropic say Claude can actually take on for government staff?**

Anthropic's premise is that government teams have more work than their headcount allows, and it presents Claude as added capacity. The tasks it names are document review, research, drafting, case processing, and coding. It says Claude does this work with reasoning that teams can review before they decide, so the decision stays with staff. According to Anthropic, that frees staff for the people and policies they serve. The company also says that local governments, national agencies, and international institutions rely on Claude.